**Questions and answers: what happens to work made in the standalone Claude Science app**

*Why does the question arise?*
On December 2, 2026, Anthropic's Claude changelog said that access through the standalone Claude Science app would close. The same entry announced that Claude Science, labeled beta, was rolling out inside Claude instead, on the web and in the Claude desktop app. People who had worked in the standalone app therefore needed to know where that work would be.

*Where does prior work end up?*
It does not go anywhere. In the changelog's words, "Prior work from the standalone Claude Science app stays on the computer or device where you used the app."

*Will old chats appear in Claude automatically?*
No. The entry names three kinds of material, which are chats, projects, and artifacts, and says they do not move from the standalone app into Claude on their own.

*How does any of it reach Claude?*
The user copies it over and chooses what to include. A person might bring across two projects and leave the remaining chats behind.

*Can every user copy right away?*
Not necessarily. Anthropic's entry cautions that an admin may need to turn this on.

*Does copying remove anything from the device?*
It does not. The changelog states, "The originals stay where they are."